# Sizing exercise: how many bytes does one Voyage AI vector take?

Take one embedding, a numeric vector representing a text, with 1024 dimensions from a Voyage AI model that supports quantization. Quantization means returning values at lower precision, and the `output_dtype` parameter selects it. The parameter has five settings, which give these sizes for the values themselves:

| `output_dtype` | Each list item | List length | Bytes |
| --- | --- | --- | --- |
| `float` (default) | 4-byte single-precision number | 1024 | 4096 |
| `int8` | 1-byte integer, -128 to 127 | 1024 | 1024 |
| `uint8` | 1-byte integer, 0 to 255 | 1024 | 1024 |
| `binary` | `int8` holding eight bits | 128 | 128 |
| `ubinary` | `uint8` holding eight bits | 128 | 128 |

Going from 4096 bytes to 1024 is the 4x saving in storage, memory and cost that 8-bit output brings. Going from 4096 to 128 is the 32x saving of 1-bit output. The last two rows have short lists because each dimension becomes one bit and eight bits share an integer, leaving 1/8 as many items as dimensions. `ubinary` returns each packed byte as is; `binary` uses offset binary, subtracting 128 from the unsigned value.

The largest row has a purpose: `float` provides the highest precision and retrieval accuracy, so it stays when those matter most.

Size also falls with fewer dimensions. On Voyage AI models that support multiple output dimensions, a 256-dimension `float` vector takes 1024 bytes. New vectors come back at that length when the request passes `output_dimension=256`. Vectors already in storage are cut to their leading dimensions and then normalized again.